Ingrid has used Claude Code on one game project for months, and its memory index has filled with long, paragraph-sized lines. The file is well under 200 lines, yet she suspects the end of it is being cut off.

The file is `MEMORY.md`, the index of Claude Code's memory. Version 2.1.83 added a second limit to it: the index now truncates at 25KB as well as at 200 lines. Line count alone therefore doesn't tell Ingrid whether her index fits. A file with few but very long lines can pass 25KB and be truncated by size, while a file of many short lines can still hit the 200-line limit. To check her index, she looks at both numbers, its size in kilobytes and its count of lines.